**Highlighting cited sentences in plain text**

To highlight the precise sentences or paragraphs Claude drew on in a plain text document, an application needs character positions, not page numbers. Claude supplies them when citations are enabled on a `text/plain` document, such as one sent on Google Cloud's Vertex AI. Whereas PDF citations report pages, these citations arrive as `CitationCharLocation` objects.